**Lookup table: from local task to built-in tool in Claude Managed Agents**

Six of the eight tools in the prebuilt toolset `agent_toolset_20260401` deal with files, search and the shell. The table starts from the task and names the tool that fits.

| The agent needs to... | Tool | What it does |
|---|---|---|
| look at a screenshot, PDF, Jupyter notebook or text file | `read` | reads a file from the local filesystem |
| save a new report | `write` | writes a file to the local filesystem |
| correct one phrase in an existing file | `edit` | performs string replacement in a file |
| list the files whose names fit a pattern | `glob` | matches files quickly by glob pattern |
| locate text that fits a regular expression | `grep` | searches text using regex patterns |
| run a test script | `bash` | executes bash commands in a shell session |

The tools can be enabled together or one at a time with `enabled: true/false`. An agent that only inspects files, for instance, can have the shell, the two file-changing tools and the web tools switched off, leaving `read`, `glob` and `grep`:

```json
{
  "type": "agent_toolset_20260401",
  "configs": [
    { "name": "bash", "enabled": false },
    { "name": "write", "enabled": false },
    { "name": "edit", "enabled": false },
    { "name": "web_fetch", "enabled": false },
    { "name": "web_search", "enabled": false }
  ]
}
```

The remaining two tools, `web_search` and `web_fetch`, have controls beyond the on/off switch: `allowed_domains` and `blocked_domains` restrict them.